An auto repair chain keeps a few containers on a back-office server so that Claude can look up job tickets. The root certificate that the installer generated is nearing its end, and a forward proxy line was added to the config last year. Is that edit a blocker?

No. For a Claude Enterprise MCP tunnel on Docker Compose, the `setup` service and `.env` must match the reference deployment apart from your own values, forward proxy lines and any `COMPOSE_PROJECT_NAME` line.

On the first host, in the deployment directory, delete the certificate authority (CA) once the tunnel has room for another. Deletion is irreversible, and the server certificate can't renew until setup passes, so run setup immediately, pasting the Owner-created setup token.

```bash
sudo rm data/ca.crt data/ca.key
(
  printf 'Setup token: '; read -rs API_TOKEN; echo
  export API_TOKEN
  docker compose run --rm -T -e API_TOKEN setup </dev/null
)
```

A successful log ends with `init completed successfully`.